Runners using a coaching app hear encouragement through their earbuds. Claude Opus 5.6 writes each line via the Claude API, and a text-to-speech engine (software that turns written text into audio) speaks it. To keep trailing dots out of the script, the developer wrote a rule in capitals:

```text
NEVER use ellipses
```

A bare rule of this kind is the less effective form for current Claude models, including Claude 4.6 and later models and Claude Haiku 4.5. The more effective form states the reason along with the rule:

```text
Your response will be read aloud by a text-to-speech engine, so never use ellipses since the text-to-speech engine will not know how to pronounce them.
```

The second version tells Claude where the text is going and what would break, and Claude can generalize from that explanation.